**Which Claude Code subagent already knows the conversation?**

When a side task in Claude Code depends on what has been discussed so far, the worker that arrives with the whole message history is a fork. It also carries over the parent conversation's system prompt and tools unchanged. If the task should instead begin from a clean context, with only the prompt you pass and none of the earlier messages, that is the behavior of a non-fork subagent. Such a subagent reads its system prompt and tool set from its definition file, with filtering applied for background runs.